Old courses keep turning up in a water utility's competency register. A field engineer took them on Skilljar, the former site for Claude courses, and the developer wonders whether the import is pulling in someone else's data.

The register uses the Admin API's list of Claude Academy enrollments, which includes current members' enrollments that count toward the organization. Where one counts depends on which event came first. If the member brought the course over from Skilljar before enrolling in it on Claude Academy, it counts toward the organization or personal account that they were signed in to when they first brought courses over. The engineer was signed in to the utility then, so those courses count there. Once any of them counts toward the organization, courses that arrive from Skilljar later can count toward it too. The register should expect such late arrivals rather than flag them as errors.